Dana runs the technical side of a company's live all-hands on Zoom and has to decide when bad sound or jerky video deserves an alarm. She needs starting numbers and the calls that supply them.

The Monitoring & Quality Bot example in the Zoom plugin's Meeting SDK Linux guide (partner-built, in anthropics/knowledge-work-plugins) alerts when audio packet loss exceeds 5% and when video falls below 15 frames per second. It checks that each statistics pointer is non-null before reading from it:

```cpp
auto* meeting_info = meeting_service->GetMeetingInfo();

auto* audio_stats = meeting_info->GetAudioStatistics();
if (audio_stats) {
    int jitter = audio_stats->jitter;
    int packet_loss = audio_stats->packet_loss_percent;
    if (packet_loss > 5) {
        alert("High packet loss: " + std::to_string(packet_loss) + "%");
    }
}

auto* video_stats = meeting_info->GetVideoStatistics();
if (video_stats) {
    int fps = video_stats->fps;
    int resolution_width = video_stats->width;
    if (fps < 15) {
        alert("Low FPS: " + std::to_string(fps));
    }
}
```

Jitter and width are read as well, but the example sets no alert on them.